Organization webhook endpoints were added to the Anthropic TypeScript SDK in version 0.137.0 on 2026-10-20, along with user profile enforcement events. Version 1.7.0, released on 2026-11-09, added the `user_profile.program_status_updated` webhook event and made organization webhook endpoints accept it. Version 1.10.0, released on 2026-11-17, added webhook events for external key failure and recovery.